**Editing exercise: correct a draft summary of the EFS S3 template**

A colleague drafted the paragraph below about the CloudFormation template for an Enterprise Frontier Safeguards (EFS) customer-held bucket. Each numbered sentence contains an error.

> (1) The review role reads transcripts when it prepares cases. (2) Every write by the review role must carry `If-None-Match`. (3) Any `anthropic-review-broker-*` role can start a removal session. (4) The verify role can run `s3:ListBucket` on the entire bucket. (5) The stack reports five role ARNs and a `TemplateVersion` of `"1"`.

**Corrections**

1. The review role, `anthropic-efs-${RoleDigest}-review`, cannot read a transcript. Neither can `anthropic-efs-${RoleDigest}-transcripts`, which writes, lists and permanently deletes objects under `transcripts/`.

2. Only `ReviewCreatesSummariesAndNotices` requires `If-None-Match`. `ReviewWritesCasesNamingTheKey`, which covers `review-cases/*`, does not. What the two share is `aws:kms` encryption with the stack's key ARN and the exclusion of source identity `anthropic-efs-review-removal`.

3. `OnlyNamedRolesMayRemove` denies `sts:AssumeRole` with `anthropic-efs-review-removal` unless the caller is `anthropic-review-broker-cases` or `anthropic-review-broker-aws` in AWS account `804820989669`.

4. For `anthropic-efs-${RoleDigest}-verify`, the role behind "Test setup" and later checks, `s3:ListBucket` stops at `inventory/*` and `safeguards-data/inventory/*`. Its view of the bucket's settings comes from read-only statements. `ReadBucketConfiguration` includes location, ownership controls, Object Lock, request payment, replication, metrics and inventory configuration. `ReadBucketTags` and `ReadIntelligentTieringConfiguration` add one action each.

5. `TemplateVersion` is `"2"`, and there are seven role ARNs: `IngestRoleArn`, `ReadRoleArn`, `MaintenanceRoleArn`, `MediaErasureRoleArn`, `VerifyRoleArn`, `TranscriptsRoleArn` and `ReviewRoleArn`. The remaining outputs are `BucketName`, `BucketRegion` (the region of the bucket and key) and `KeyArn` (the KMS key that encrypts the bucket).